**Settings that control the model in Claude Code**

Several Claude Code settings combine to give full control over the model users run on:

- `availableModels` restricts which named models users can switch to.
- `enforceAvailableModels` extends that allowlist to the Default option.
- `deniedModels` and `availableModelsMatch` block specific versions that an `availableModels` entry would otherwise permit.
- `model` sets the initial selection when a session starts.
- `ANTHROPIC_DEFAULT_SONNET_MODEL`, `ANTHROPIC_DEFAULT_OPUS_MODEL`, `ANTHROPIC_DEFAULT_HAIKU_MODEL` and `ANTHROPIC_DEFAULT_FABLE_MODEL` control what the matching aliases resolve to.